# How to Set Up Claude Tag and Get It Ready to Fix Bugs

Claude Tag lets people in a Slack channel hand work to Claude by mentioning `@Claude`. It is available on Team and Enterprise plans on Anthropic's first-party service. Setup happens once for the whole organization, and the person who does it must be an Owner in the Claude organization.

1. Open the setup page at `claude.ai/admin-settings/claude-tag`.
2. In Slack, send this message to get a pairing code:

   ```
   @Claude connect
   ```

3. Enter the code on the setup page. This pairs the Slack workspace with the Claude organization.
4. Set a monthly spend limit, which caps how much of the organization's usage balance Claude Tag can use.
5. Add Claude to channels and launch.

From the moment of launch, everyone in a channel that Claude is in can use it. Individual members have no setup of their own to complete.

Launching does not give Claude a way into the organization's other systems. Claude Tag begins with no access of its own to external services, so connecting them comes next. Connect the services Claude will work in, such as the issue tracker or the data warehouse. For code, grant repositories to the Claude GitHub App.

The GitHub step matters to an engineering team that wants bug fixes. Claude Tag can take a bug that someone reports in a Slack channel and return a draft pull request, and that use needs GitHub. Grant the relevant repository before asking the channel to try it.